The hostnames were on the allowlist, yet Claude Desktop on 3P still could not reach company mail and files from the architecture studio's office network. Marta, the network engineer, confirmed that `microsoft365.mcp.claude.com` was permitted and then remembered that the studio's secure web gateway also sorts traffic by application.

That second filter can explain the symptom. The remote Microsoft 365 connector is the Anthropic-hosted service that gives Claude access to Outlook, OneDrive, SharePoint, and Teams data. A firewall or secure web gateway that filters by application can classify the connection to it as Model Context Protocol (MCP) traffic and block it, even when the host itself is allowed. Marta's fix is to add a rule that allows MCP traffic to the connector service's host, alongside the existing host rule. An organization whose deployment uses a different connector hostname applies the rule to that hostname.